After a company hackathon that ran from 09:40 to 17:20 UTC, organizer Bea wants one token total per participant for exactly that window. She sends those times to the Claude API's Get Per-User Token Usage endpoint:

```http
GET /v1/organizations/analytics/user_usage_report?starting_at=2026-05-14T09:40:00Z&ending_at=2026-05-14T17:20:00Z
```

She does get aggregated totals, but the window shifts. When `bucket_width` (the optional time-bucket size) is omitted, each row aggregates the requested range with `starting_at` and `ending_at` each rounded down to the hour. Her request therefore covers 09:00 to 17:00, picking up forty early minutes and dropping the last twenty.

Hour-aligned boundaries avoid the surprise. Alternatively, `bucket_width=1m` splits each user into per-minute rows, provided `ending_at` is set and the range spans at most 24 hours. This legacy endpoint requires a Claude Enterprise plan and an API key with the `read:analytics` scope.